A security lead at a ticketing company cares about some issues that other teams would ignore, and he wonders whether an automated pull request reviewer will force its own idea of noise on his project.

His concern is false positive filtering, the step in which the Claude Code Security Reviewer (the GitHub Action in anthropics/claude-code-security-review) removes findings that are low-impact or likely to be wrong. By default it excludes categories such as Denial of Service vulnerabilities, rate limiting concerns and open redirect vulnerabilities. That default is not fixed. The filtering can be tuned as needed for a given project's security goals.

The action has an optional input for this, `false-positive-filtering-instructions`, which takes the path to a text file of custom filtering instructions. It has no default value. The repository's `docs/` folder gives more detail on custom filtering instructions.